An invoice-sorting service runs unattended, with no person logging in. Its developer wants it to have its own Okta identity for calling the Claude API, and he is looking at the list of app types in the Okta Admin Console.

Workload Identity Federation (WIF) lets such a service exchange an Okta-issued JWT for a short-lived Anthropic access token. The Okta side has two parts.

First, create a new app integration of type **API Services**, which is the OIDC machine-to-machine type. Note the **Client ID** that Okta generates, because it becomes the `sub` claim of the app's access tokens.

Second, configure the default authorization server, or create a new custom one, with an audience, a scope, an access policy and any custom claims to match on. Exact navigation varies with the Okta org configuration and admin console version.